Short shopper questions and long product comparisons arrive in the same inbox at a bicycle retailer's help desk. The developer wants to route them to two different model families and needs the exact strings for a lookup table.

On Claude Models on Google Cloud (Google managed), the Agent Platform IDs for Claude Sonnet are `claude-sonnet-5-6`, `claude-sonnet-5-5`, `claude-sonnet-5` and `claude-sonnet-4-6`, matching Sonnet 5.6, 5.5, 5 and 4.6. Claude Haiku 5.5 is `claude-haiku-5-5`. Claude Haiku 4.5 is the odd one in this group: its ID is `claude-haiku-4-5@20251001`, with a date after an `@`.

A Python call that routes a short question to Claude Haiku 4.5 keeps that suffix:

```python
from anthropic import AnthropicVertex

client = AnthropicVertex(project_id="MY_PROJECT_ID", region="global")

message = client.messages.create(
    model="claude-haiku-4-5@20251001",
    max_tokens=1024,
    messages=[{"role": "user", "content": "Do you sell inner tubes?"}],
)
```

For the comparisons, the same call takes a Sonnet ID such as `claude-sonnet-5-6`.